**Q: I maintain a spreadsheet of what each Claude model can do and how much it can handle, and I copy those values into our config by hand. Can my program ask Anthropic for this instead?**

Yes, the Models API on Claude Platform serves that purpose. It lets your code query a Claude model's limits and capabilities, so the application can look them up without relying on a hand-copied table.

For reference, the published figures for Claude Opus 5.6 (`claude-opus-5-6`) include a 1M-token context window, a maximum output of 128K tokens, and text and image input with text output. The API reference for listing models, at https://platform.claude.com/docs/en/api/models/list, is the place to learn how to make the call.